**Q: Our DBA normally gives apps a role that can only read and write rows, and runs schema changes separately. Is that enough for the Claude apps gateway?**

It isn't. Give the Claude apps gateway a PostgreSQL role that can create and alter tables. The gateway, the self-hosted service that signs Claude Code users in and forwards their requests to your model provider, runs its own schema migrations at boot, so it needs those rights itself.

You point the gateway at the database in the `store` block of its `gateway.yaml` configuration file:

```yaml
store:
  postgres_url: ${GATEWAY_POSTGRES_URL}
```

On a fresh database you can watch the migrations happen: the gateway writes lines such as `migration 1 applied` to stderr before it starts listening.